A systems administrator at a small design studio keeps an aging Linux build server. A developer on her team connects to it from Claude Desktop over SSH, and the error details read `no matching key exchange`. The server needs a key exchange method that Claude Desktop accepts, so the change is made on the SSH server. If Desktop's text says `jump host`, the change goes on the jump host instead.

She keeps one SSH login open until a second login works, which protects her from a lockout. Anyone who signs in with a DSA key adds an ECDSA key first. Then she updates OpenSSH, checks `sshd_config` and the files in `/etc/ssh/sshd_config.d/`, and adds `ecdh-sha2-nistp521` to each `KexAlgorithms` line whose list doesn't start with a hyphen. If she edited a line, she tests the configuration and then reloads `sshd`:

```bash
sudo sshd -t
```

The developer then quits and reopens Claude Desktop.